**Q: I'm new to routines in Claude Code cloud sessions. Why does the schedule suggest an odd time a few minutes after the hour? Wouldn't 9:00 sharp be better?**

The offset is intentional. The Claude Code 2.1.283 release (September 25, 2026) changed new routine schedules in cloud sessions to default to a few minutes past the hour. It also added a note that routines set exactly on the hour can start several minutes late.

A routine scheduled for 9:00 sharp may therefore begin several minutes after 9:00. The change was to the default for new routine schedules, so if you set a routine exactly on the hour anyway, allow for that possible late start.